Two pods used to serve the connection between Claude and a music school's lesson-booking server. After a certificate migration on Kubernetes, the school's developer sees only one and would like the earlier size back.

The single pod is left over from the procedure. While the certificate option of an MCP tunnel in Claude Enterprise is being changed, both installs run together, and all installs must total at most three tunnel clients (pods and hosts). Beside a default Helm install, which has two, the second install was set up with a `gateway.replicaCount` of `1`.

With the first install removed, she can raise the second install's `gateway.replicaCount` to the value that the first install had and apply the change, using the second install's name. This last step is optional and applies only to Helm installs.